Changing or revoking Claude's access to an MCP server requires no reconnect when the connection runs through AnythingMCP, and it can be done at any time, according to the plugin's Claude marketplace listing. The access is first set during sign-in, where the user picks precisely the MCP servers that Claude is allowed to reach. AnythingMCP is the plugin that turns a business's APIs into tools Claude can use.